**Q: I've been playing with the CopilotKit finance assistant from claude-quickstarts and it handles follow-up questions nicely. But my guess is that it loses the thread once the server restarts. True?**

Your guess is correct. Each chat thread maps to one managed session in Claude Managed Agents, which is why the agent remembers the conversation and follow-ups work. The server holds that thread-to-session map in memory, so every restart, and every serverless cold start, begins fresh sessions. The README's verdict is "Fine for a demo, not for production."

To see what a session is doing, use the Console trace URL that the server logs for each session. It lets you watch the raw agent activity side by side with the chat.